Reading through a test session, the developer of an insurance-claims triage tool notices her agent handing work to a helper she never wrote. She had created the agent with the `multiagent_20261001` type and configured nothing about helpers, so she suspects a bug.

It is default behavior in Claude Managed Agents (beta). On the `multiagent_20261001` type, `subagents` is enabled by default, and so is its `inline_agents` setting. With `inline_agents` enabled, the agent can delegate to agents it defines itself, without a developer having placed them on a roster. Each delegated piece runs in its own thread with a fresh context window, sharing the session's container and filesystem.

If she likes that flexibility, she needs to change nothing. If she wants to stop self-defined helpers, she can set `subagents.inline_agents` to `{"type": "disabled"}`, and disable `inline_agents` under `workflows` too when workflows are on.